Expecting one company-wide identity to work everywhere, a developer at a coworking-space booking tool issued an organization-scoped key for the bot's machine account. It works in the default workspace but not in the one named "Front desk".

An Anthropic service account (`svac_...`) is a named, non-human identity that lives at the organization level. Every service account is a member of the organization's default workspace, which explains why the first calls succeeded. Acting in any other workspace requires adding the service account as a member of that workspace, so the fix is to add it to "Front desk".

Switching credential type would not avoid the step. The membership requirement covers service account keys scoped to the organization and also federated tokens obtained through Workload Identity Federation, whose exchange fails when the service account is not a member of the token's workspace.